A developer might be building a web-based AI application, designing an integration where ease of use comes first, or exposing a service that needs processing or authentication on the server side. All three cases point to the same choice within the Model Context Protocol (MCP): a remote MCP server. It suits them because it lives on the internet and any MCP client that is online can reach it.